The `Authorization` header that Claude sets itself does not always reach its destination in Claude Tag. For some Anthropic and GitHub hosts covered by an allow entry, `ghcr.io` among them, Agent Proxy removes that header, and some tools can fail as a result. An allow entry is a Bundle domain entry with the action `{"type": "allow"}`. This removal comes in addition to the decryption that Agent Proxy performs on requests to the entry's hosts. The Claude Tag API that creates allow entries is in beta and limited to Claude Enterprise organizations.